The Claude Fable 5.2 migration guide describes what changes when an application moves to `claude-fable-5-2`. It addresses two starting points. The first is Claude Fable 5.1, and the second is a Claude Opus model. A developer currently running on either one can use the guide to see which changes come with the switch to Claude Fable 5.2.